**I set `MCP_CONNECTION_NONBLOCKING=0` in my Claude Code CI job, but startup gives up on my slow server after about five seconds. Where does that number come from?**

It's the default of `MCP_CONNECT_TIMEOUT_MS`, which is 5000 milliseconds. The variable sets how long blocking MCP startup in a non-interactive session waits for the connection batch before Claude Code takes its snapshot of the tool list.

It applies in two situations: when `MCP_CONNECTION_NONBLOCKING=0`, which makes a non-interactive session wait for MCP servers at startup, or for servers marked `alwaysLoad: true`. To allow 15 seconds:

```bash
export MCP_CONNECTION_NONBLOCKING=0
export MCP_CONNECT_TIMEOUT_MS=15000
```